**Q: I'm a data scientist trying Claude Code on a Jupyter notebook in VS Code. Anything I should do differently from normal code files?**

Two habits matter when editing Jupyter notebooks with the Claude Code VS Code extension, one before the edit and one after.

Before you ask for an edit, save the notebook. That way Claude works from your latest cells. If you've just changed a cell, save first and then send your request.

After Claude replaces a code cell, rerun that cell to restore its output. A replaced cell with no output under it needs to be run again.